**Why access control depends on listed agents**

Limiting what a delegate can reach in Claude Managed Agents (beta) works through its definition: declare only the MCP servers it needs. An inline agent, made up on the spot by the lead agent or by a workflow, has no definition to trim and uses the lead agent's servers and tools. Inline agents are on by default in two places, delegation and dynamic workflows. To allow only listed agents, set `inline_agents` to `{"type": "disabled"}` under `subagents` and under `workflows`, and put at least one agent in each `predefined_agents` list. These settings belong to the `multiagent_20261001` type, which Amazon Bedrock lacks.